€2.8M+ in annualized savings within three months is the headline figure in Anthropic's case study on Duvo, a startup that builds operations agents on Claude. It was captured across processes nobody had systematically run before. The customer was the online grocer Rohlik Group, whose CRO, Olin Novák, said that the first result came from a single process and that the company was by then running dozens.